**Q: I'm on Claude's Free plan. Someone told me I can still use my Claude account to sign up for plugins. True?**

That's correct. Anthropic's December 16, 2026 announcement lists five plans for the Sign in with Claude beta: Free, Pro, Max, Ultra and Team. Sign in with Claude is the feature that lets you create an account with a supported plugin, or log in to one, using your Claude account; plugins connect Claude to apps and tools. Free is on the list together with the other four plans, so you can use the beta. The plugin you want to use also has to be one that supports Claude as a sign-in option.